Priya runs operations for an online tutoring company whose lessons happen over embedded Zoom video. She wants one screen that shows what the company has used this month, where it is heading, how that compares with last month and which lessons ran heaviest.

The Minutes Calculation for Billing guide in the partner-built Zoom plugin has an example for this. It sits in the GitHub repository anthropics/knowledge-work-plugins, at `partner-built/zoom-plugin/skills/general/use-cases/minutes-calculation.md`. Its JavaScript function `getUsageDashboard()` summarizes Zoom Video SDK usage in participant-minutes, the sum of each participant's session duration, which is the Video SDK's billing unit.

The function returns an object with four parts:

- `currentMonth`: period, sessions, participant-minutes and estimated cost
- `projection`: projected minutes, projected cost and daily average
- `previousMonth`: last month's total and the percentage change
- `topSessions`: the ten sessions with the most participant-minutes

Each part answers one of Priya's four questions.